**From one manager's variance report to a department library**

An FP&A manager writes a Claude skill that pulls monthly variance reports and passes it to teammates. Several analysts check that it works and is safe. The finance champion, an adopter who maintains the team's plugin, then moves it into the Finance plugin so that every finance teammate receives it. Accounting adds skills for journal entries and Treasury adds skills for daily cash management, all approved by a champion or admin. These stages, Build, Vet, Promote and Spread, make up the skill flywheel.